Once a wedding-planning chatbot has Claude's API remembering each conversation between turns, its developer deletes the prompt-caching setup, reasoning that a server holding the history must be caching it too. She also lowers next quarter's cost forecast.

Both steps are mistakes. The chatbot uses message threads, a beta feature of the Claude Messages API (header `message-threads-2026-08-12`) in which the server briefly stores the conversation so that later requests send only new messages. A thread caches nothing for you. Cache breakpoints, the points marked for prompt caching, are still the developer's choice, just as in a request with no `thread` field, although some caching limits differ inside a thread.

Pricing does not change with a thread, and neither do rate limits. The gains are smaller requests and a lower, steadier time to first token, so she restores her breakpoints and the original forecast.